**`extra_body` and its three conditions**

`extra_body` may receive `temperature`, `top_p` or `top_k` during an upgrade to the `anthropic` Python SDK 1.x, but only when three conditions hold together. The upgraded code still sends API version `2023-06-01`, the call pins an older model, and the code visibly depends on the setting. If any one of them fails, the parameter is deleted from the SDK call. Relocating it is a decision for the project owner.

```python
temperature=0.3                   # 0.x argument, breaks on 1.x
extra_body={"temperature": 0.3}   # only if all three conditions hold
```